Marcus is tidying twenty shared Claude Code shortcuts into folders for his platform team, and a colleague worries that everyone will have to learn new names once the files move.

They won't. In the namespaced layout described by the command-development skill of Anthropic's plugin-dev plugin, slash command files sit in subdirectories of `.claude/commands/`. The subdirectory leaves the command's name unchanged and appears as a namespace in `/help`:

```
.claude/commands/
├── ci/
│   └── build.md        # /build (project:ci)
└── git/
    └── commit.md       # /commit (project:git)
```

So `.claude/commands/ci/build.md` is still `/build`, and `.claude/commands/git/commit.md` is still `/commit`. The skill recommends this layout for 15+ commands with clear categories because it groups them logically and makes related commands easier to find. It also notes that `.claude/commands/` is a legacy format, with `.claude/skills/<name>/SKILL.md` preferred for new skills.